At a company that sells inventory software, product manager Daniel hears three requests from customers. They want AI assistants to see stock information, to perform actions in the software, and to combine it with other services into longer processes. His first plan is three separate projects with three separate designs.

All three requests fall within what the Model Context Protocol (MCP) standardizes. MCP is an open protocol connecting LLM applications to outside data and tools, and it gives applications a common way to:

- share contextual information with language models, which covers the stock data
- expose tools and capabilities to AI systems, which covers the actions
- build composable integrations and workflows, which covers the combined processes

Daniel can therefore scope the work as one MCP integration and map each customer request to one of those purposes.